**Order of checks when a message thread hits its compaction trigger**

Terse one: message thread, threshold compaction, async tools. At what point do I test for unfinished calls?

*Answer:* Every time a response contains a `compaction` block, test after confirming the block's `content` isn't `null` and before sending the create request for a new thread. Search your own copy of every message you sent on the thread, including the request that reached the trigger, which the API didn't store. Look for a call whose latest `tool_result` has `status: "running"`. If one exists, don't create the thread; continue without `thread`. Thread compaction is in beta (headers `message-threads-2026-08-12` and `compact-2026-01-12`) on the Claude API, Claude Platform on AWS, and Claude in Microsoft Foundry.